**HTTP status and stop reason: two layers of failure in structured outputs**

Structured outputs is the Claude API feature that makes a response, or a strict tool's input, follow a JSON schema. Its failures surface in two places: the HTTP status code of the request, and the `stop_reason` field of a response that was returned. An application has to inspect both.

Error statuses come first. A 400 error that rejects the schema points at something the developer must change, namely a feature that structured outputs doesn't support or a nonstandard keyword named in the error message. Removing these is the fix, and most SDK helpers can transform a schema containing unsupported constraints. A 429 or 529 error can arrive before Claude has run at all, while the API is compiling a JSON output schema. The remedy there is to send the request again later.

A 200 status carries no promise that the content matches the schema. A safety refusal shows why: Claude, for example `claude-opus-5-6`, keeps its safety and helpfulness properties when structured outputs are in use, and a refusal comes back as 200 with `stop_reason: "refusal"`. The refusal message outranks the schema constraints, so the text might not match, and the generated tokens are still billed.

| Signal | Meaning | Response |
|---|---|---|
| 400 on the schema | Unsupported feature or nonstandard keyword | Edit or transform the schema |
| 429 or 529 before Claude runs | Can occur during schema compilation | Retry later |
| 200 with `refusal` | Claude declined for safety reasons | Don't parse; tokens are billed |
| 200 with `end_turn` | JSON output finished | Parse it |
| 200 with `tool_use` | Strict tool input is ready | Parse it and run the tool |

Any stop reason outside the last two rows means the output might not match the schema.